Staging and production of a wedding-planning app should use different workspaces on Claude Platform on AWS. The Go developer has hard-coded one workspace ID and edits the file before each deploy.

The Anthropic Go SDK supports Claude Platform on AWS, in beta, and it accepts the workspace in two ways. The client comes from this package:

```go
import anthropicaws "github.com/anthropics/anthropic-sdk-go/v2/aws"
```

The developer constructs it by calling `anthropicaws.NewClient(ctx, cfg)`, where `cfg` is an `anthropicaws.ClientConfig` value. The workspace is given either by setting `WorkspaceID` on that config or by setting the `ANTHROPIC_AWS_WORKSPACE_ID` environment variable.

The environment variable suits this app. Each deployment exports its own `ANTHROPIC_AWS_WORKSPACE_ID`, and the same Go code runs in staging and in production with no edit before a release.